Five dollars is what a fitness-coaching startup has decided to allow its meal-plan agent after the first, smaller allowance ran out. The developer's Python call passes `"5.00"` and is rejected.

The allowance is a session budget on Claude Managed Agents (beta). Its `amount` is a string holding a whole number of US cents, so $5 is written `"500"` and decimal forms aren't accepted. The Python SDK changes the budget through a session update:

```python
updated_session = client.beta.sessions.update(
    session.id,
    budget={
        "type": "limit",
        "max_list_cost": {"amount": "500", "currency": "USD"},
    },
)
print(updated_session.budget.max_list_cost.amount)  # 500
```

The returned session shows the new cap at `updated_session.budget.max_list_cost.amount`. The session must already have a budget, and the new amount must be strictly greater than the list cost (spend at public list rates) that it has consumed.